A new imaging workstation has arrived in Beatrix's cell biology lab, and she wants Claude to run long analyses on it. Claude Science connects such machines with remote control, which uses one command to link the machine over HTTPS. It suits a Linux machine, an Apple silicon Mac, or a Windows PC with WSL.

1. At claude.ai/science, she selects **Add compute** under **Remote compute** and copies the command.
2. She runs the command in a terminal on the workstation and signs in with the same Claude account and organization.
3. She answers yes to the setup questions. On a Mac, the GPU question gets a no unless she needs the GPU.
4. Back in the **Add compute** window, she picks the machine and selects **Start new chat**.

Setup also asks where to save results, and pressing Enter accepts `~/claude-science-work`.